Data shared through files, databases or global state links parts of a COBOL system in ways that static analysis does not show. Such hidden links are the reason COBOL modernization carries risk, Anthropic argues, and the value of having AI explore a codebase automatically lies in catching them ahead of migration, before they cause trouble. Examples are initialization sequences that influence runtime behavior, file operations that couple modules together, and shared data structures. Anthropic's article "COBOL Modernization with AI: Breaking the Cost Barrier" refers to them as implicit dependencies.